**Q: I came across SEP-2484 while reading about MCP. Can I treat its text as the current rules for the protocol?**

Treat it as history first. SEP-2484 is a Model Context Protocol (MCP) proposal titled "Require Conformance Tests for Standards Track SEPs to Reach Final Status". Paul Carleton authored it, its creation date is 2026-03-27, its type is Process, and its status is Final. Once it reached Final, its text was frozen as a record of the design that was accepted, so anything changed in the protocol afterward does not appear in it. When you need authoritative requirements, read the current MCP specification together with its changelog, and use the SEP to understand what was agreed and why.